`adaptive` thinking is required for `"drop_block"`, the `thinking.block_binding.prefix_mismatch_behavior` value that keeps Claude requests succeeding by dropping invalid thinking. The requirement matters in one migration case. A running conversation holds an editable file in `system` or the opening message, keeps both as last sent, and receives file updates as appended `tool_use` / `tool_result` pairs. If `system` or the opening message changed earlier in that conversation, requests must send `"drop_block"` as well.

```json
{"thinking": {"block_binding": {"prefix_mismatch_behavior": "drop_block"}}}
```

The snippet shows only this setting.